Ibrahim teaches a programming course and runs Claude on a practice repository. He wants it to read files and run shell commands, to stay away from fetching web pages, and to trigger a short message before each shell command.

The Claude Code Base Action, which runs Claude Code in GitHub Actions workflows, takes these rules as inline JSON in its `settings` input. The `permissions` object holds `allow` and `deny` lists of tool names. The `hooks` object defines commands that run around tool execution, and a `PreToolUse` entry pairs a `matcher` with hooks of `"type": "command"`. The action's README example fits his case:

```yaml
settings: |
  {
    "permissions": {
      "allow": ["Bash", "Read"],
      "deny": ["WebFetch"]
    },
    "hooks": {
      "PreToolUse": [{
        "matcher": "Bash",
        "hooks": [{
          "type": "command",
          "command": "echo Running bash command..."
        }]
      }]
    }
  }
```

This allows `Bash` and `Read`, denies `WebFetch`, and attaches the `echo` command to `Bash`.